Which HTTP method modifies an existing session resource or environment in Claude Managed Agents (beta)? It is `POST`, and the target is the item's own URL, ending in its ID. For a resource attached to a session, the URL is `/v1/sessions/{session_id}/resources/{resource_id}` and the operation is UpdateResource. For an environment, the URL is `/v1/environments/{environment_id}` and the operation is UpdateEnvironment.